A zero is not always proof that a deleted Claude Code agent proxy profile had no credentials. The Compliance API counts the credentials removed with a profile on a best-effort basis, and sometimes the number cannot be determined. In that case the `ccr_agent_proxy_profile_deleted` activity sets `deleted_credentials_unknown` to true and shows 0, even though the deletion may have destroyed credentials. Check that flag before relying on the figure in `deleted_credential_count`.